**Do environment keys live outside the backup? I figured worker authentication in self-hosted Claude Managed Agents would be unaffected when we put an older database back.**

They are affected. Environment keys, which workers use to authenticate, return to the state they had when the backup was taken. That cuts both ways: a key you revoked after the backup is valid again, and a key you created after the backup no longer exists.

Three `cma-server-admin` subcommands, run from the old archive's top directory, close the gap. `list-keys` shows the keys of an environment, `revoke-key` shuts off a key that came back to life, and `mint-key` issues a replacement for your own workers whose key disappeared. Do this after starting the old server and before starting the sandboxes.